**Problem set: sizing requests for Claude Platform usage reports**

These exercises concern the Usage and Cost Analytics API (beta; `/v1/organizations/analytics/usage` and `/cost`) and the legacy Admin API reports (`usage_report/messages` and `cost_report`) in a Claude Console organization.

**1. How many ranges does a 90-day read with `time_bucket_width=1d` need?**
Three. One analytics request spans at most 31 days, so 31 + 31 + 28 covers it.

**2. And three full days with `1m`?**
Three again, because minute buckets cap a request at 24 hours.

**3. One busy day at `1m`, with one row in every minute: does it fit on one page?**
No. That is 1,440 rows, and the analytics `limit` counts rows, up to 1,000. At the default of 20 it takes 72 pages.

**4. Does a week of hourly buckets fit in one page of `usage_report/messages`?**
Yes, if `limit` is raised to 168. The legacy `limit` counts buckets: default 7 and maximum 31 for `1d`, 24 and 168 for `1h`, 60 and 1,440 for `1m`.

**5. A script polls a legacy report every ten seconds. Is that acceptable?**
No. Repeated polling should stay at about once a minute. Following `next_page` while `has_more` is true may go faster than that.

**6. An analytics read ends at 18:50 UTC. Where does it really end with `1d`, and with no width?**
At the preceding UTC midnight with `1d`, and at 18:00 with no width. The start rounds down by the same rule. To compare the two reads, put both ends on UTC midnight.